Installing a script on the Claude apps gateway server doesn't make it available to a policy that runs it after file edits. The command executes on each developer's machine, so a path such as `/usr/local/bin/audit-edit.sh` must be present on all client operating systems matched by the policy. Such organization-wide Claude Code commands are declared in the policy's `hooks` key:

```yaml
hooks:
  PostToolUse:
    - matcher: "Edit|Write"
      hooks:
        - { type: command, command: /usr/local/bin/audit-edit.sh }
```